**Q: We tested, and our provider doesn't review Auto mode actions for one model our team really needs. What should we do in Claude Desktop on 3P if that hasn't changed by the deadline?**

Turn off **Allow Auto mode**, whose configuration key is `autoModeEnabled`. The deadline is February 16, 2027, at 10 AM Pacific Time (18:00 UTC), when Claude Code's built-in safety check ends. After that, an Auto mode action that needs a review and doesn't get one waits for a user's approval or doesn't run.

Turning the setting off removes Auto mode from both the Claude tab and the Code tab. The removal takes effect once each user quits and reopens Claude Desktop.